**Q: I heard that Claude Code still stops to ask before something like `rm -rf ~` under `--dangerously-skip-permissions`, even when the command has a `$(…)` in it. True?**

True as of Claude Code 2.1.208. That release made catastrophic removals, with `rm -rf ~` as the changelog's example, prompt when they appear in commands containing `$(…)`, backticks or `<(…)`. The prompt appears both under `--dangerously-skip-permissions` and in auto mode. This matches the plain form of the command: a catastrophic removal in a command that uses one of those three shell constructs now gets the same prompt as the removal written without them.